A developer at a publishing house uses the Anthropic Python SDK to have Claude draft long reference chapters. Some responses stop at a limit partway through, so she pastes the partial text into a new prompt and asks for the rest.

Version 2.25.0 of the SDK, released on 2026-12-22, added a beta feature for this case, called resumption. To continue a response that stopped at a limit, she sends the `resumption-2026-10-08` beta and enables `resumption`. The release also added server timeouts: `server_timeout_minutes` sets how long the server works on a request.

Two related additions arrived in 2.25.0 as well. The SDK's middleware gained `BetaAutoResumeMiddleware`, and threads gained the ability to resume a turn from its token. If she upgrades, she should note that `stop_details` in the beta types became a union, so its type needs checking before a refusal's fields are read.